Sometimes a design system that an organization shares as a plugin is listed in Claude Desktop on third-party (3P), yet Claude can't read its brand and style templates. This differs from a design system that never appears, which is diagnosed through `main.log`. For a visible but unreadable one, inspect the plugin's layout. The plugin's own folder can have a name such as `acme-design-system`, but the folder inside it that contains the design system's files must be named exactly `design-system`.